`zoom_v-sdk_linux_bot_qt.cpp` is the main entry of `videosdk-linux-qt-quickstart`, the Linux Qt project in the Zoom plugin's SDK wrappers guide (anthropics/knowledge-work-plugins). Five header and source pairs accompany it. `QtMainWindow` is the main window, `QtVideoWidget` displays video, and `QtVideoRenderer` performs YUV→RGB rendering. `QtPreviewVideoHandler` deals with self video, while `QtRemoteVideoHandler` deals with remote video.